The `cold-start-interview` skill in the litigation-legal plugin (GitHub repository anthropics/claude-for-legal) includes a rule for in-house vocabulary in its profile template. When a template section uses in-house-only terms such as "ASC 450 reserves" or "board / audit committee memo" and the user's role is not in-house, Claude is told either to omit that part or to translate the wording into the equivalent solo or firm-associate concept. The skill adds a firm limit: "Do not carry the accounting-standard language into a solo profile."